Two departments of the same company should not each send a request: a single application serves the whole company, and once it has been submitted nobody applies again. It comes from the organization that plans to use the safeguards or the data retention exemption. Every government agency, by contrast, files separately. That is how Enterprise Frontier Safeguards (EFS), in beta, is requested in the Verification Portal on Claude Platform, Claude Platform on AWS, and Claude Models on Google Cloud (Anthropic managed).